Anthropic's current SDKs look for credentials in the order used by the `ant` CLI, minus the CLI's platform steps. As a result, Workload Identity Federation comes before the active profile. Three older version ranges swap that pair and try the active profile first: Python before 2.0, TypeScript before 1.0 and PHP before 1.0. The TypeScript SDK before 1.0 additionally tries a `default` profile ahead of federation.